**Q: I'm new to this area and trying to explain Chainguard to my manager. What does it give us, and why do companies use it?**

According to its Claude Marketplace listing, Chainguard supplies engineers and AI agents with artifacts that are hardened, trusted and production-ready. The listing names three reasons that organizations use it. The first is to prevent AI supply chain attacks. The second is to increase engineering velocity while reducing toil. The third is to maintain continuous compliance. For a manager, the short version is that Chainguard is a software supply chain security product, labeled "Powered by Claude," that serves both human engineers and AI agents. The three benefits are the listing's claims about the product.